**Suppose I break the config and `mcp-proxy` fails to start after a Docker Compose redeploy of our Claude Enterprise MCP tunnel. What's the recovery sequence?**

The sign of a healthy proxy is `mcp-proxy listening` in its log. When that line is missing after you recreate the containers, first stop the tunnel client so that this host takes no requests:

```bash
docker compose stop tunnel-client
```

Next, correct the error. Finally, repeat the full command rather than a part of it, from the install's deployment directory:

```bash
docker compose stop tunnel-client &&
  docker compose up -d --force-recreate mcp-proxy tunnel-client &&
  sleep 5 && docker compose logs mcp-proxy
```

Check the new output for `mcp-proxy listening` before moving on to the tunnel client's log.